**How five legal-clinic skills connect to /deadlines: a comparison**

In the legal-clinic plugin (GitHub repository anthropics/claude-for-legal), the `/deadlines` skill maintains a law school clinic's deadline ledger at `~/.claude/plugins/config/claude-for-legal/legal-clinic/deadlines.yaml`. Five other skills in the plugin connect to it. Two offer to put deadlines in, two read the file, and one gives priority to deadlines that are close.

| Skill | When it applies | What it does |
|---|---|---|
| `/client-intake` | Intake surfaces a timeline urgency | Offers `/deadlines --add` with pre-populated fields |
| `/draft` | A filing draft references a deadline | Offers to add it |
| `/status` | Producing status output for a case | Reads the ledger and includes that case's upcoming deadlines |
| `/semester-handoff` | Students are departing | Reads the ledger for all active deadlines on their cases |
| `/supervisor-review-queue` | Formal review is enabled | Gives priority to deadlines near their cutoff |

The two input skills differ in where they notice a date. For `/client-intake`, the examples are an eviction notice date, an asylum filing deadline and a hearing date. For `/draft`, they are an answer coming due and an objection window. Each of them makes an offer to add the deadline.

The two reading skills differ in scope. `/status` looks at the relevant case, while `/semester-handoff` looks across the cases of departing students so that each handoff memo carries the deadlines forward. The review queue is conditional, and its priority rule applies only in clinics that have turned formal review on.

Even with these connections, `/deadlines` only tracks dates. It does not file or serve anything, as filing happens outside the plugin, and it sends no scheduled or push notifications. The skill mentions that a scheduled cron could be added later, subject to explicit opt-in by the professor at each clinic.